**Q: My script approves connector requests through Anthropic's Admin API, and several different failures come back as HTTP 400. How do I tell them apart?**

Read `error.details.error_code` in the response body. When the Approve Connector Request endpoint (`POST /v1/organizations/connector_requests/{directory_connector_id}/approve`) fails with one of its specific errors, that field holds the code, such as `connector_request_denied`, `connector_requires_setup` or `block_not_removed`. Many codes share status 400, so branch on the code rather than on the status. The endpoint can also return the general HTTP errors that any method can return, so keep a fallback path for those.

This endpoint belongs to the Connectors API, which is in beta and open to Claude Enterprise organizations only. Claude Platform (Claude Console) organizations and organizations with HIPAA readiness enabled cannot use it. A request without the header `anthropic-beta: ce-connectors-2026-09-16` returns `404`.